A ferry operator's developer is moving its passenger-notice plugin from hand-made uploads to scripted releases. The version he meant to start from is blocked by its content scan, and he is tempted to upload a fresh one at once.

Uploading is the last resort during release pipeline setup with Claude Platform's Plugins API, since members can lose a plugin that isn't pinned yet after an upload. He takes the first case that fits:

1. Another stored version has the content he wants served. He repeats the step **Check the scan of the version you want served** for it.
2. The plugin is not pinned and the scan does not withhold its served version. He completes setup with that version, then uploads the new one as a build.
3. Otherwise he uploads a new version and repeats the step, contacting support if the result repeats with nothing left to change.